A youth soccer coach on Claude Pro wants a parent to help maintain the carpool sheet. He only has her work address, and he thinks she may use Claude under a personal one, if at all. He types the address hoping for a hint either way.

Email invitations to an artifact, in beta on Pro, Max, Ultra, Team and Enterprise plans, work in this case. The invitee needs a Claude account to accept, but she can use her existing account even if it has a different email address from the one invited. Sending to her work address is therefore fine.

Claude doesn't tell the inviter whether the invitee has an account. The coach sends the invitation from the sheet's "Share" menu and, to find out whether she has an account, asks her directly.